**The discernment-nudge skill: purpose and design**

Anthropic's anthropics/skills repository on GitHub includes a skill called discernment-nudge, defined in skills/discernment-nudge/SKILL.md. A skill is a folder of instructions that Claude loads to handle a particular kind of task. This one tells Claude to invoke it before finalizing a substantive answer or draft that the user may act on. Where it applies, Claude adds two or three short follow-up questions to the end of the reply. Each question refers to something specific in the answer and helps the user check key facts, probe the reasoning or assumptions, or notice missing context. The nudge appears at most once per conversation.

The skill gives its own rationale. People often accept an AI answer at face value, particularly one that is confidently written and well structured. It calls this usually fine. The exception is an answer someone will act on by spending money, making a health decision, citing a claim or committing to a plan. There, a brief moment of reflection can expose a bad assumption or a gap in context before it matters, and the skill means to supply that moment gently, without obstructing the answer.

Three habits from the AI Fluency framework shape the questions. Checking facts asks which claims are worth verifying and against what. Questioning reasoning asks where the logic took a step the user might want justified. Noticing missing context asks what the answer had to assume because the user did not say. The skill aims to model these habits and not to lecture about them.

Silence remains the default. The skill has Claude nudge only when something concrete deserves reflection and the user has not already signaled that verification is covered. It stays off when it would be noise or would override what the user said.